**Q: Experienced scVI user here. How does `transfer_labels` in the bio-research plugin's scvi-tools skill pick genes, and does the query get its own gene selection?**

The query does not get its own selection; it inherits the reference's genes. In the skill's label transfer reference, from Anthropic's knowledge-work-plugins repository, the function copies the reference `X` into `layers["counts"]`, selects highly variable genes with the `seurat_v3` flavor on that layer (3000 by default, via `n_top_genes`), and subsets the reference to them. The query is then cut down to the reference's `var_names` and given its own `counts` layer.

```python
adata_ref.layers["counts"] = adata_ref.X.copy()
sc.pp.highly_variable_genes(
    adata_ref,
    n_top_genes=n_top_genes,
    flavor="seurat_v3",
    batch_key=batch_key,
    layer="counts"
)
adata_ref = adata_ref[:, adata_ref.var["highly_variable"]].copy()

adata_query = adata_query[:, adata_ref.var_names].copy()
adata_query.layers["counts"] = adata_query.X.copy()
```